# Briefing: When and Where clean-data-xls Runs

**What it is.** The clean-data-xls skill belongs to the financial-analysis vertical plugin in Anthropic's anthropics/financial-services repository on GitHub. It gives Claude instructions for cleaning up spreadsheets: whitespace gets trimmed, inconsistent casing gets fixed, numbers stored as text are converted, dates are standardized, duplicates are removed and columns of mixed type are flagged.

**When it applies.** The skill is meant for data that is messy, inconsistent or in need of preparation before analysis. Its trigger phrases are "clean this data", "clean up this sheet", "normalize this data", "fix formatting", "dedupe", "standardize this column" and "this data is messy".

**Where it runs.** Two environments are covered. Inside Excel, as an Office Add-in, Claude is told to use Office JS directly, working within this call:

```js
Excel.run(async (context) => {...})
```

Cells are read through `range.values`, and formulas for helper columns (extra columns placed next to the original data) are written like this:

```js
range.formulas = [["=TRIM(A2)"]]
```

The choice between changing data in place and using a helper column still has to be made in Excel. For a standalone .xlsx file, the instruction is to use Python with openpyxl.

**What needs the user's approval.** Destructive operations require confirmation first. The skill names three of them: removing duplicates, filling blanks and overwriting originals. Removing duplicates is among the skill's listed jobs and "dedupe" is among its triggers, and the instruction to confirm with the user still covers that operation.